**Orchestrator pattern: parent agent launches sessions from a script. Affected?**

*It also updates a deployment now and then. Cloud sandbox, `limited` networking, `api.anthropic.com` allowed.*

Yes, both actions are in scope. The Claude API restrictions on limited sandboxes in Claude Managed Agents (beta) matter when sandbox code creates or updates agents, sessions, environments, or deployments. While you review the script, look for two more cases: saving vault credentials with API calls, and redeeming a fallback credit. Whether a specific call fails depends on what it does and which Claude organization owns its key. To keep the affected calls working, move them out of the sandbox, and do it before December 14, 2026, since the API accepts many of these calls only before that date.